After saving a new assistant for a podcast show-notes service, the developer wonders which settings were chosen on her behalf. She passed only a model name and wants to log what was actually stored.

In Claude Managed Agents (beta), the response to creating an agent (a reusable configuration) answers that. It echoes the configuration and fills in defaults for omitted `model` fields. An agent created with `model="claude-opus-5-6"` comes back with:

```json
"model": {
  "id": "claude-opus-5-6",
  "effort": { "type": "medium" },
  "speed": "standard"
}
```

The response also adds the agent's `id`, such as `agent_01HqR2k7vXbZ9mNpL3wYcT8f`, its `type` of `"agent"`, its `version`, and the timestamps `created_at`, `updated_at` and `archived_at`. For a newly created agent like this one, `version` is 1 and `archived_at` is `null`. Logging the returned object gives her the filled-in effort and speed.